**Comparing the Reporting Clocks for Unanticipated Problems**

The example text on unanticipated problem (UP) reporting in the NIH/FDA protocol template, which is bundled with Anthropic's clinical-trial-protocol skill, contains five deadlines. They differ in what starts the clock and in whether the template states a length.

*Deadlines left to policy*

- A UP that is a serious adverse event is reported to the Institutional Review Board (IRB) and the Data Coordinating Center (DCC)/study sponsor. Time counts from the investigator becoming aware of the event.
- Any other UP goes to the same recipients under its own separate limit, again counted from the investigator's awareness.
- Every UP should be reported to the Office for Human Research Protections (OHRP), the supporting agency head (or designee), and appropriate institutional officials as required by the institution's written reporting procedures. Here the starting point is different: it is the IRB's receipt of the report from the investigator.

For these three, the template gives a placeholder that the writer fills in according to policy.

*Deadlines stated as 10 working days*

The additional example text for device protocols concerns unanticipated adverse device effects and cites fixed limits.

- Under 21 CFR 812.150(a)(1), the investigator submits a report to the sponsor and the reviewing IRB as soon as possible, and in no event later than 10 working days after first learning of the effect.
- Under 21 CFR 812.150(b)(1), a sponsor who conducts an evaluation of the effect under 812.46(b) reports the results to the Food and Drug Administration (FDA), all reviewing IRBs and participating investigators. The limit is 10 working days after the sponsor first receives notice of the effect. The sponsor then submits whatever additional reports the FDA requests.

The two device limits are equal in length, but one begins with the investigator's knowledge and the other with the sponsor's first notice.